Hana leads a platform team and writes the launch command that her colleagues paste into their shells. She wants the overview screen for background Claude Code sessions to start with a chosen model, permission mode and MCP configuration, all stated on the command line.

That screen is agent view, a research preview opened with `claude agents`. In Claude Code v2.1.142 the command began accepting nine flags:

- `--permission-mode`
- `--model`
- `--effort`
- `--dangerously-skip-permissions`
- `--settings`
- `--add-dir`
- `--plugin-dir`
- `--mcp-config`
- `--strict-mcp-config`

Hana's command would use `--model`, `--permission-mode` and `--mcp-config`, and every colleague who runs it needs v2.1.142 or later. One later fix concerns `--effort`: from v2.1.210, `claude agents --effort` accepted `ultracode` instead of silently dropping it.